**Q: Can I pass a local path like `data.csv` straight into `sessions->create` for Claude Managed Agents? I'm on the PHP SDK.**

A session's file resource refers to a file ID, so the file has to be uploaded first. Step one is `$client->files->upload(...)`, which returns an object whose `id` identifies the stored file. Step two is creating the session with that ID in its `resources` argument, alongside the path where the file should be mounted.

```php
use Anthropic\Beta\Sessions\BetaManagedAgentsFileResourceParams;
use Anthropic\Core\FileParam;

$file = $client->files->upload(
    file: FileParam::fromResource(fopen('data.csv', 'r'), contentType: 'text/csv'),
);

$session = $client->beta->sessions->create(
    agent: $agent->id,
    environmentID: $environment->id,
    asyncTools: ['type' => 'enabled'],
    resources: [
        BetaManagedAgentsFileResourceParams::with(fileID: $file->id, mountPath: '/data.csv'),
    ],
);
```

The agent and the environment must already exist. This code needs PHP SDK 1.0.0 or later, because earlier versions require a `type:` argument on most `::with()` calls.